OpenTelemetry export is a monitoring feature of Claude Desktop on third-party (3P), the deployment mode that uses an organization-configured inference provider. It exports to the organization's own collector, and many capabilities of the Compliance API and the Analytics API can be achieved this way. Organizations managed from the Enterprise Admin Console have a further option: they can turn on the Compliance API and read administrator activity from its Activity Feed.